An organization that reaches Claude through a third-party provider such as Amazon Bedrock, or that uses customer-managed encryption keys, zero data retention (including for Claude Code), the HIPAA-ready configuration or certain custom data retention settings, is among those left out of one Team and Enterprise beta. The feature unavailable to such organizations is the redesigned Claude projects experience that Anthropic announced on November 30, 2026.